A travel-booking startup wants Claude to check hotel availability on websites that build their content with JavaScript. The team already runs browser automation on its servers, but it is unsure which side drives the browser.

The browser use tool on the Claude API fits this task, and the startup's application does the driving. It works as an agent loop with three repeating moves. Claude returns calls to member tools, the individual browser operations such as `navigate` and `read_page`. The executor, meaning the part of the application that controls the browser and produces tool results, runs those calls. The application then sends the results back in its next Messages API request.

The cycle continues until Claude answers the user in text. No browser action runs on Anthropic's side, so the startup's own automation performs every click and page load.